Federation rule tokens have a limit in the Admin API. An access token that comes from a federation rule, even one with the `org:admin` scope, cannot invite an admin, give a member the admin role, or change or remove an admin in a Claude Console organization. For those requests, an admin can use the access token from signing in with the `ant` CLI, sent from an allowlisted address if IP allowlisting is on.